**Declaring the parameters an action accepts**

To state which parameters a one-click Action takes in the Claude Agent SDK email-agent demo, write a JSON Schema with `type: "object"` and a `properties` map. Every entry has `type` and `description`, with `enum` and `default` available, and a `required` array may list mandatory names. This schema goes in `parameterSchema`, which joins `id`, `name` and `description` as the mandatory fields of the TypeScript interface `ActionTemplate`. Only `icon` can be left out.

```typescript
parameterSchema: {
  type: "object",
  properties: {
    recipient: { type: "string", description: "Email recipient" },
    subject: { type: "string", description: "Email subject" }
  },
  required: ["recipient"]
}
```